`unknown` is the verdict value that matters most when you set up an LLM judge, the second model that grades answers in an eval. In Claude Academy's Meridian example, a verdict (the judge's decision on one answer) must be `correct`, `incorrect`, or `unknown`. The third value gives the judge a way out, an option to say that it can't tell. Leave it off, and the judge has to guess between the other two whenever it isn't sure.